**Is the extra plumbing worth seven points?**

A weather-data company has a Claude Opus 5.6 agent that repairs ingestion scripts and waits on long validation runs. The developer has Anthropic's speed reminder, which opens like this:

```text
One of your commands was slow. From now on, make slow commands finish sooner.
```

Pasting the full reminder into the system prompt takes a minute. Delivering it as a system message, an instruction the application adds to the running conversation, means timing each command.

Anthropic measured both on Claude Opus 5.6. The system prompt placement trimmed average time by about 8 percent. The system message, triggered by slow commands, trimmed it by about 15 percent, with similar quality and a slight rise in cost. The developer builds the trigger in the Claude API application: send after any command over 15 seconds, no more than once a minute, and keep each reminder in the history.